**Q: My GitHub Actions workflows that run Claude are set to `@v1`. Am I right that this already meets the version requirement for auto mode after February 16, 2027?**

Yes. Anthropic's December 18, 2026 deprecation notice for auto mode says that GitHub Actions workflows must use `@v1`, or v1.0.298 or later, to keep using auto mode. Since your workflows use `@v1`, they satisfy that requirement. Any workflow pinned to a release earlier than v1.0.298 needs to move to `@v1` or to v1.0.298 or later before February 16, 2027, when auto mode will begin requiring server-side safety checks.